`claude` and `anthropic` are words to keep out of the homepage hostname of a Sign in with Claude OAuth app (beta). If a live app's hostname contains or imitates either one, only test users can sign in. The same restriction takes effect when Anthropic declines a change to the live app, or when 14 days pass without approval of it. Submitting a further change doesn't reset that 14-day period.